**Member names on Claude Team and Enterprise plans**

A member's name on a Claude Team or Enterprise plan can be edited by that member only. It is not possible to change another user's name on their behalf. Each user makes the edit personally after logging in to their own Claude account, using the "Full name" field under Settings > General.